A video-captioning service has session-creation code written while its server called the Claude API. The company is now routing model traffic through its own model gateway, and the developer is checking which session options to keep.

One to remove is `async_tools`. In self-hosted Claude Managed Agents, async tools are available with four inference providers: `anthropic`, `bedrock`, `vertex` and `foundry`. With `gateway`, the field should be left out when creating a session. The same applies in AWS GovCloud, even though `bedrock` is otherwise on the supported list.

The name to search for depends on the SDK language:

| Language | Field |
| --- | --- |
| Java, PHP | `asyncTools` |
| C#, Go | `AsyncTools` |

The captioning service's custom tools, MCP tools and worker-run tools are a separate matter, and they stay available with `gateway` as with every provider.